From the build server, a developer of a mural-proposal drafting tool wants to end one runaway agent job, but all he knows is which environment it belongs to.

Stopping a session in self-hosted Claude Managed Agents (beta) targets a work item, the queued unit a worker claims, so he needs its ID. He first calls List Work Items with `Authorization: Bearer $ANTHROPIC_ENVIRONMENT_KEY`, since that endpoint rejects the organization API key. He then sets `ANTHROPIC_WORK_ID` by hand, because it isn't set automatically outside the worker host. The Python SDK call, made with the organization API key, is:

```python
import os

import anthropic

client = anthropic.Anthropic()

work = client.beta.environments.work.stop(
    os.environ["ANTHROPIC_WORK_ID"],
    environment_id=os.environ["ANTHROPIC_ENVIRONMENT_ID"],
)
print(work.state)
```

By default the item moves to `stopping`, then to `stopped` once the worker confirms the shutdown.